Most attempts finished without any request for advice when Claude Sonnet 5.5 worked through 20 SWE-bench Pro problems, one attempt each, with Claude Opus 5.5 available to consult. In this Anthropic check, run September 24, 2026, the count was zero at the default `high` effort and rose only to 3 or 4 problems at `xhigh`. Where Sonnet 5.5 did ask, it was on the attempts that ran for the most turns. The mechanism connecting the two models was Claude Platform's advisor tool.